**Q: Which tools does the Maven Bio connector expose? Exact names, please.**

The Maven Bio listing in the Claude marketplace shows 16 tools for this life sciences data connector. Six begin with get_: get_artifact, get_deals, get_financials, get_financings, get_monitors and get_recent_events. Three begin with research_: research_bio_evidence, research_entity and research_landscape. Two begin with search_: search_documents and search_entities. The remaining five are aggregate_records, fetch_related, list_artifacts, match_entity and read_document. The listing itself presents all 16 as one alphabetical list, from aggregate_records to search_entities, and it states that the Maven Bio MCP server enforces read-only access.